Filling an interactive diff viewer with a real commit begins at the command line with `git show <commit> --format="%H%n%s%n%an%n%ad" -p`. What that command prints is then parsed into the `diffData` structure, which organizes a diff by file, hunk and line, and the commit's metadata goes into the header area of the viewer. This procedure is the one prescribed by the playground skill's diff review template in the GitHub repository anthropics/claude-plugins-official.